The Redo plugin for Claude, which lets merchants manage their Redo store from Claude, has three listed parts. One is a connector, also named Redo, that connects to `mcp.getredo.com`. The other two are skills: `redo-analytics`, used for questions about a store's numbers, and `redo-process-return`, used for acting on returns. All three appear under "What's included" on the plugin's Claude marketplace listing.